**Our roles are named like `anthropic-efs-ingest`. Should I switch to another setup file while fixing them?**

*Anthropic's access to our S3 bucket broke. Since I have to touch the IAM roles anyway, it seems like a good moment to move to a different setup file.*

Stay on the setup you already have. If the IAM roles of your customer-owned Amazon S3 bucket for Enterprise Frontier Safeguards (EFS, in beta) have fixed names, such as `anthropic-efs-ingest`, restore that same setup and don't move it to a different setup file. The file you actually deployed is your reference. The usual method for your tooling applies: rerun the apply command for Terraform, recreate identically named roles for your own tooling, or contact your Anthropic account team at once for CloudFormation.